**Q: I've seen that Anthropic's public spend limits `POST` only handles individual users. Does that mean I have to cap people one at a time on our Claude apps gateway too?**

No. Anthropic's public `POST` is user-only today, but the Claude apps gateway's endpoint at `/v1/organizations/spend_limits` accepts three values for `scope.type`:

- `user` targets one developer. Pass their OpenID Connect (OIDC) `sub`, the stable user ID your identity provider assigns, as `scope.user_id`.
- `rbac_group` targets an identity provider (IdP) group by name. Pass the name as `scope.rbac_group_id`.
- `organization` sets the org-wide default.

A group scope looks like this:

```json
{"type": "rbac_group", "rbac_group_id": "contractors"}
```